A help desk technician, Colleen, has two tickets with the same complaint: installing Claude Code ends with "Claude Code does not support 32-bit Windows". She needs a quick way to tell whether the PC or the terminal window is at fault.

She has each user run one line in the same PowerShell window that produced the error:

```powershell
[Environment]::Is64BitOperatingSystem
```

The first user sees `True`, so the operating system is fine. The error came from `Windows PowerShell (x86)`, which runs as a 32-bit process. That user closes the window, opens `Windows PowerShell` without the x86 suffix, and runs the install command again.

The second user sees `False`, which means the PC runs a 32-bit edition of Windows. Switching windows won't help there, because Claude Code requires a 64-bit operating system.